Detect, summarize, package, continue: that is the sequence a Claude Messages API request goes through once its input tokens hit the configured trigger threshold. Detection of the threshold comes first. A summary of the conversation so far is generated next and placed in a `compaction` block. Last, the response proceeds using the compacted context. The beta feature that performs this sequence is threshold compaction.